A clinical data manager has a volunteer who signed the consent form and then turned out not to qualify on a blood test. He needs to know what to call this, what to record, and whether the person can try again.

The clinical-trial-protocol skill in Anthropic's anthropics/healthcare repository has Claude settle these points in Section 5.4, Screen Failures, with a target of 20 lines. It defines a screen failure as a participant who consents but does not meet eligibility. The protocol is to state that screen failures are documented with the reason, and that they are reported to the IRB (institutional review board) and in study records. The skill does not fix a rule on second attempts. Each protocol specifies whether re-screening is allowed and under what circumstances.